Claude Cowork keeps the record of a run in the conversation after the work is finished. Anthropic's guide to Claude Fable 5 advises reviewing the result as one would a colleague's, by opening the files Claude produced and reading them. If something appears off, the user can scroll back through the listed steps, including the files Claude read and the tools it used, and expand its thinking to see the reasoning behind a decision. Asking "Where did this figure come from?" also works, and Claude points to where the number originated.